**Worked examples: turning existing data into decisions at Montgomery County Food Bank**

Montgomery County Food Bank serves a Texas county that its Claude customer case study calls the fourth-fastest-growing in the United States. About one in six residents and one in four children there experience food insecurity, and in one month of a government shutdown the food bank served neighbors more than 115,000 times. Three examples show how it used Claude to analyze data.

**Example 1: what an agency pays for food.** The sourcing team noticed that many partner agencies still bought supplemental food from grocery stores at retail margins. It walked one agency through Claude in Excel to see what the agency bought, where, and at what price, then compared those prices with the food bank's at-cost rates from retail partners. The agency, the first to buy through the food bank, shifted all its food purchasing there and, by the food bank's report, spent 40% less.

**Example 2: what to sort.** The input was exports from the food bank's older inventory system. Claude parsed them to show which items in mixed loads were worth sorting in house. The remainder went to other agencies in pallet-size cartons, so staff and volunteers stayed on food.

**Example 3: where the food bank stands among peers.** The input was public Form 990 filings, which are the financial statements nonprofits publish. President and CEO Scott Burns downloaded them for local peers and for similarly sized food banks nationwide. Claude compared government versus donor funding, pounds distributed, meals and fundraising efficiency, replacing work meant for outside consultants and showing the board more than year-over-year growth. Burns then applied the comparison event by event to decide where staff time returns the most.